**Q: I'm new to all this. If I hook my work tools up to Claude, it can just read them, right? It can't do anything in them?**

That's not how Anthropic describes it. In its May 1, 2025 announcement of Integrations, the feature for connecting apps and tools to Claude, Anthropic said that Claude "can take actions across every surface" once your tools are connected. Reading is the other half. According to Anthropic, connecting your tools gives Claude deep context about your work, including project histories, task statuses and organizational knowledge. Anthropic's claim is that this makes Claude a more informed collaborator that helps you execute complex projects in one place.